Holding `meeting:read` is enough for Zoom REST API calls in the scheme laid out by the Zoom plugin for Claude, and `meeting:read:admin` works as well. Connecting a bot to real-time media has two requirements instead: the `meeting:read:admin` scope plus an account with RTMS enabled. These per-pattern requirements appear in the plugin's event-subscription guide, "Retrieve Meeting Details and Subscribe to Events", in the anthropics/knowledge-work-plugins repository.